# How to verify and remove a Claude Tag channel manager

A channel manager in Claude Tag, the Claude app in Slack, is a member who has been delegated the setup of specific channels through a custom role. Both the check and the removal start from the channel's page under **Claude's access > Channels** in Claude admin settings.

**Verify that the role works**

1. Open the channel's page and select **Add managers**.
2. Look at the people you added directly. Anyone marked **Not in effect** has an access level that doesn't support the role.
3. Change that member's level to **Custom roles** on the Members page, because the role works only on that level. If your identity provider manages access levels, map a group containing the manager to **Custom roles** instead.
4. Ask the manager to open the channel's Configure page, reached from the **Configure** link in any Claude reply. An active manager sees the **Default model**, repository, and access bundle cards there.

**Remove a manager**

1. Select **Add managers** on the same channel page. Current managers appear at the top of the list, each with a check mark.
2. Select the member you added directly, or the group you added, to remove it.

Removal has a narrow effect. The person's access level stays as it was, any other custom roles they hold remain, and the manager cards vanish from their view of the Configure page.

**What gets recorded**

The organization's audit log notes when a channel is assigned to a channel manager role or removed from it, along with the role and the number of channels before and after. It also notes which settings a manager saved from the Configure page, such as the default model, repositories, or channel instructions. Those entries name the fields that changed and omit the values entered.